**Q:** First time reviewing an Agent Skill for our organization. A colleague on another team wrote it, and I've read `SKILL.md`. Am I finished?

**A:** Not yet. The enterprise review checklist applies before you deploy any Skill, whether a third party or an internal contributor wrote it. Its first step is to read all content in the Skill directory: `SKILL.md`, every markdown file it references, and any bundled scripts or resources. The second step is to verify that scripts do what the Skill says they do. Run them in a sandboxed environment and confirm that the outputs align with the Skill's description. Further steps then cover adversarial instructions, network calls, credentials, tools, redirect destinations, and exfiltration patterns.